**The Claude Tag admin guide on Claude Academy**

The Claude Tag admin guide is a tutorial hosted on Claude Academy at `https://academy.claude.com/tutorials/claude-tag-admin-guide`. It picks up after an organization has launched Claude Tag, the Team and Enterprise plan product that brings Claude into Slack channels. Launch is the last setup step, where Claude is added to channels and Claude Tag is turned on. The tutorial's topics for the period that follows include access, spend, and a phased rollout.